**Helm succeeded, but self-hosted Claude Managed Agents still runs old images**

A success message from Helm doesn't prove that a Kubernetes deployment of self-hosted Claude Managed Agents switched to its new images. The earlier images go on running when a copied values file still refers to them. The fix is to update that reference so it names the images built from the new archive. Search the server and sandbox values files for three keys: `image.tag`, `image.reference`, and `image.references`.